The Resend connector in the Claude marketplace can administer Resend API keys and webhooks. For API keys, its listing names three operations: create, list and remove. For webhooks, which serve event notifications, it names five: create, list, get, update and remove. The connector is an MCP server, and the tools `create-api-key` and `create-webhook` appear in its tool list.